During a server move, a bike-sharing operator's developer left one folder behind on a machine that has since been erased. The maintenance assistant's containers have nothing to read, but last night's backup holds a complete copy.

The folder was `data/`, from a Claude Enterprise MCP tunnel on Docker Compose. When all of `data/` is lost and the backup is current, recovery takes three steps in order:

1. Restore `data/` with the same owner and mode that it had.
2. Update the server certificate. The copy in the backup can be expired, so restoring the files is not enough.
3. Create both containers again.

Without a current backup, the directory is rebuilt by a different procedure. On a research preview tunnel, these steps apply only from release 3.0.0 onward.